Moving a Claude Messages API request that turns thinking off, or that sets a thinking token budget, onto certain models breaks it. Both `thinking` types involved, `"disabled"` and `"enabled"` (extended thinking with `budget_tokens`), return a 400 error there. What works is leaving `thinking` out, which gives adaptive thinking, or sending `{"type": "adaptive"}`. The models that behave this way are Claude Opus 5.5 and Opus 5.6, Claude Sonnet 5.5 and Sonnet 5.6, Claude Fable 5, Fable 5.1 and Fable 5.2, and Claude Mythos 5, Mythos 5.1 and Mythos 5.2.